**Decision Guide: Choosing a TRES Finance Plugin Skill When Numbers Need Checking**

The TRES Finance plugin for Claude Code offers several skills for review work on a TRES Finance ledger. The right one depends on the question at hand.

**You do not know which report to pull.** Use `tres-report-advisor`. State the goal, whether month-end, audit, tax or reconciliation, and it recommends the matching TRES Finance report, then points you to the relevant tabs, columns and export API types.

**You want wallet balances checked against an outside reference.** Use `tres-asset-balance-validation`, which compares TRES Finance wallet balances with DeBank. Both token balances and DeFi (decentralized finance) protocol positions are included. You receive an interactive HTML report and a PDF, with status badges reading match, minor, major, missing, untracked or position.

**The ledger and on-chain balances disagree, and you want to close the difference.** Use `tres-recon-gaps`. A reconciliation gap here is a discrepancy between the TRES ledger and on-chain balances, and the skill queries, shows and resolves such gaps in an interactive HTML dashboard that has plug-once and auto-fill actions.

**A swaps or trade clearing account does not net to zero.** Use `tres-asc845-swap-reprice-skill`. It reprices swap inflow legs following ASC 845 (Nonmonetary Transactions). The skill retrieves subtransactions over MCP (the Model Context Protocol) and uses bundled Python scripts to preview and plan the changes, and it waits for your confirmation before applying `setManualFiatValue`.